After an acquisition, a developer on a restaurant-reservation app can sign in to Anthropic under both the old company's name and the parent company's. He is about to attach the app's AWS account and figures that, if it lands under the wrong name, he can drag it over later.

He can't. Once a cloud account is linked in the Verification Portal (https://portal.anthropic.com), you cannot move it to another organization yourself; a move requires the Anthropic account team or Anthropic support. The check takes seconds and comes before **Link account**. The name of the current organization appears at the bottom of the portal's sidebar. If it shows the old company and the link belongs with the parent, he clicks the name and selects the other organization, and only then enters the AWS account ID.